# Runbook: after a restore of self-hosted Claude Managed Agents on Kubernetes

A restore can leave two follow-up jobs, one immediate and one due before a later upgrade.

## Now: start autoscaled servers

Autoscaled servers that were stopped for a restore stay at zero replicas after the server's usual `helm upgrade` command. The same happens when they are stopped for an upgrade or a rollback. Two consecutive runs start them:

1. Add `--set server.autoscaling.enabled=false --set server.replicas=2` to the command. Keep both options on any retry after a failure.
2. Once the servers are ready, run the command without the two options. Autoscaling resumes, and the server count briefly falls to one.

A conflict reported by Helm calls for the fix for `.spec.replicas` conflicts.

## Before upgrading from 0.16.0 or earlier: save orphaned files

An upgrade from 0.16.0 or earlier can permanently delete the `/workspace` volumes of sessions lost in a restore, and also those of deleted sessions. Rescue the files while the old release is still running.

The dispatcher, which manages an environment's sandboxes, logs the affected sessions. Query it once for each environment, with that environment's namespace in place of `cma`:

```bash
kubectl -n cma logs deployment/cma-dispatcher --since=6m \
 | grep "could not check the claim's session" | grep "403 Forbidden"
```

Read the session from the text after `session_id` on each line. These lines appear every 5 minutes, so wait and repeat the query if an expected session is absent. Then copy the files that you need from those sessions' volumes, using your own Kubernetes tools.